**A ledger of side effects: what each plugin repair costs**

Several repairs in the Claude Platform Plugins API leave something behind that cannot be reversed. This ledger lists the price of each for an organization-owned plugin in a `manual` marketplace, the kind that the API can upload to. A member-owned plugin in a `manual` marketplace is outside its reach, and the owner stores new versions in claude.ai.

**Resending a failed upload without checking.** *Price:* a possible duplicate. No endpoint takes an `Idempotency-Key`, and one version cannot be deleted on its own. *Cheaper path:* read the failed response's status first to tell whether the files were stored.

**Uploading a new version to an unpinned plugin.** *Price:* members can lose the plugin through content scanning. A pinned plugin serves a new version only when someone chooses it.

**Re-uploading after `503` `registration_pending`.** *Benefit:* the server reruns the registration of the skills with claude.ai. *Price:* one more identical version, normally served at once, with the same risk to members. The upload is still the correct step, even with `x-should-retry: false` or a scan that is `processing`. After Create a plugin, it is sent as a version of `details.plugin_id`, because repeating the create only returns `409 plugin_name_taken`. After Create a version, whose files were stored as `details.plugin_version_id`, it is the same request, sent after any `retry-after` wait.

**Falling back to an earlier version.** *Benefit:* once retries have stopped, setting `served_version_id` to a version that worked makes the server register its skills again. *Price:* the plugin is pinned, and pinning cannot be undone.